A consultant builds plugin collections for three clients and wants each client to test his zip file against claude.ai before connecting it. One client has a Claude Enterprise organization, one uses only the Claude Console, and one has Claude Enterprise with HIPAA readiness turned on.

Only the first client can run the test. The check is Validate Plugin Marketplace Archive (`POST /v1/organizations/plugin_marketplaces/validate_archive`), which belongs to the Plugins API, and the Plugins API is available to Claude Enterprise organizations only. Claude Platform (Claude Console) organizations do not have it. Organizations with HIPAA readiness enabled do not have it either, which rules out the third client.

The first client uploads the marketplace `.zip` using an Admin API key with the `read:plugins` or `write:plugins` scope.